During a long Claude Code session you may want to know what is taking up the context window and then condense it while staying in the same session. To see what is consuming context right now, run `/context`. To swap the accumulated history for a summary, run `/compact`; any instructions you type after it, in the form `/compact [instructions]`, tell Claude Code what the summary should concentrate on.